**Q: A plugin I want comes with its own connector. Will I need to sign in separately for each Cowork task and chat? And why did Claude ask me to confirm when I turned the plugin on?**

One sign-in is enough. In third-party deployments, Claude Desktop v4.23118.0 (2026-11-05) added sign-in for a plugin's own connector in Cowork and Chat, and that single sign-in serves all your tasks, chats and scheduled tasks.

The prompt came from the same release. It added a confirmation before you add, upload or turn on a plugin that your organization didn't provide.